**Customer account: a Claude Cowork session that moved from laptop to phone**

Armmand Hosseini works in Customer Success at Ramp and was quoted in Anthropic's July 7, 2026 announcement of Claude Cowork for mobile and web. Cowork is the Claude product to which a user delegates a task. Hosseini said:

"I built a dashboard to track my clients while traveling. I started on my laptop and picked the session up on my phone while waiting for my bag to come out. It just held the thread."

The account matches the first change Anthropic listed for the launch, which is that work follows the user from one device to another. Someone can begin a task at their desk, look in on it from their phone and retrieve the finished output wherever they are.

Hosseini's account appeared alongside Anthropic's figures on how Cowork gets used. Software development was a small share: Anthropic reported that more than 90% of usage was something else, most of it everyday knowledge work. Business operations and content creation were the largest categories and together accounted for roughly half of all usage. The examples Anthropic offered were a client deck built from call transcripts and pipeline data, a renewals tracker with flagged risks made from a folder of contracts, and a variance memo drafted after reconciling a quarter's spend.